Daniel emails a new copy of his design QA report after every review, and his teammates keep opening last week's attachment. Nobody can say how many serious issues are still unresolved, and small departures from the design system pile up quietly between sprints.

Claude Cowork can publish the drift report as an artifact, which gives the design-system team one link to the report. Daniel asks:

```
Publish that drift report as an artifact for the design-system channel. Keep a running tally of high-severity items still open.
```

The second sentence answers the "how many are left" question by having the artifact track open high-severity items. To refresh the artifact, Daniel re-runs the skill that produces the report, such as a custom `/drift-review` skill saved from an earlier review, or he schedules that skill to run.